# Worked example: picking a Claude review for a GitLab team with its own runners

A team hosts its code on GitLab, operates its own CI runners, and has a Claude API key. It wants Claude to review every merge request on those runners. There are five ways to get a review from Claude: Code Review, the `/code-review` command, Ultrareview, Claude in your own CI, and a reviewer that you write as a subagent or skill. They vary in trigger, location, and eligibility, so the team tests them against its needs.

**Step 1: Code Review.** This feature, for Team and Enterprise plans, fails on two counts. It reviews repositories hosted on GitHub, and the team uses GitLab. Its reviews also run in a managed environment on Anthropic infrastructure and don't run in self-hosted environments.

**Step 2: Options that start from a session.** A person starts Ultrareview from Claude Code, and a custom subagent or skill is invoked during a session. Neither is triggered by a merge request event.

**Step 3: Claude in CI.** With GitLab CI/CD, the pipeline's events start the review, for example every merge request, and the job runs on the team's own CI runners. Eligibility requires a Claude API key or cloud provider credentials, and the team has a key. A team on GitHub gets the same arrangement through GitHub Actions, with pull request events.

**Step 4: A check before the merge request.** Developers can also review their work earlier by running this command on their branch in Claude Code:

```text
/code-review
```

The review takes place in the developer's own Claude Code session, and the command is available to anyone on any plan.

**Result:** GitLab CI/CD handles every merge request, and `/code-review` covers checks on a branch.